An **Owner** in a claude.ai organization can do everything on the Security posture page: see it, attest, clear attestations, and turn it off and on. The same holds for a **Primary owner** and for a member whose custom role has **Owner access**, a row on the role's **Admin permissions** tab. Where custom roles lack a **Security posture** row, no role besides these three gives access to the page.